A nursery owner who sells rose bushes receives a letter asserting two patents, one numbered with `PP` in front and the other with `RE`. His lawyer needs to know how the letters affect the review. The infringement-triage skill in the ip-legal plugin of anthropics/claude-for-legal tells Claude to check the asserted patent's number first and to branch on a `D`, `RE` or `PP` prefix. `RE` marks a reissue patent. Claude treats it as the utility patent it reissued and flags the reissue-specific defenses: intervening rights under §252, the recapture rule and the original-patent requirement. `PP` marks a plant patent, a separate regime under 35 U.S.C. §161 for asexually reproduced plant varieties. The skill does not analyze plant patents and routes them to plant-patent counsel. `D` marks a design patent, which has its own test.